A site owner who wants to understand how a site performs in Bing search, find out what is wrong with its indexing or crawling, and decide which sitemap, backlink and content fixes should come first has a plugin aimed at that work in the Claude marketplace. Those three tasks of analysis, diagnosis and prioritization make up the listed purpose of Bing Webmaster Tools - Automations.app, found under claude.com/marketplace/plugins.